**Q: Could someone show me a plain, complete example of an MCP server asking the client's LLM a question? I learn better from real JSON.**

Here is a basic `sampling/createMessage` request, which a Model Context Protocol server sends to have the client sample an LLM:

```json
{
  "method": "sampling/createMessage",
  "params": {
    "messages": [
      {
        "role": "user",
        "content": { "type": "text", "text": "What is the capital of France?" }
      }
    ],
    "modelPreferences": {
      "hints": [{ "name": "claude-3-sonnet" }],
      "intelligencePriority": 0.8,
      "speedPriority": 0.5
    },
    "systemPrompt": "You are a helpful assistant.",
    "maxTokens": 100
  }
}
```

Only `messages` and `maxTokens` are required in `params`. The client MAY ignore `modelPreferences` and MAY modify or omit `systemPrompt`. Sampling is deprecated as of protocol version 2026-07-28 (SEP-2577) and remains in the specification for at least twelve months.